A developer of a hotel concierge bot likes to be polite to the model. When she returns lookup answers to Claude, she opens the message with a sentence such as "Here is what I found" and places the answers after it.

That order is backwards for the Claude API. In the user message that returns tool results, every `tool_result` block (the answer to one tool call) must come before any text content. Parallel tool use, where Claude requests several tools in one response, depends on two formatting rules: all results return in a single user message, and no text appears ahead of them.

The simplest fix is to drop the greeting. In Python, where `tool_results` is the list of `tool_result` blocks, the message becomes:

```python
{"role": "user", "content": tool_results}
```

Should the concierge bot need to add text to that message, it goes after the last `tool_result` block.